Amplitude, Clay and Rogo were among the teams already building on Claude Managed Agents with self-hosted sandboxes, according to Anthropic's May 26, 2026 recap of Code w/ Claude London. Self-hosted sandboxes, announced at that conference in public beta, move an agent's tool execution to an environment that the customer configures.